Every year Suleiman Martin's five-a-side football team goes away for a weekend, and every year the group chat collapses into arguments about dates and restaurants while two people miss the message that the departure time moved.

Tineo, a travel-planning service that also connects to Claude as a marketplace plugin, offers three features for planning together: shared itineraries, polls and checklists. The shared itinerary holds flights, stays, transport, activities, tickets and travel documents in one place that can be updated as plans take shape. A poll gives the team a way to settle the restaurant question, and a checklist tracks what still needs doing. Tineo's stated aim is that everyone can help shape the trip and keep up with changes. Should Suleiman connect it to Claude, he needs a Tineo account, and Claude can then invite his travel companions.